**Getting a query engine from a LlamaIndex vector index for use with Claude**

After documents are indexed, a retrieval-augmented generation (RAG) pipeline needs an object that accepts questions, which LlamaIndex calls a query engine. "RAG pipeline with LlamaIndex", the Python notebook published in the Claude Cookbook on March 1, 2024, derives it directly from `index`, the `VectorStoreIndex` built over the loaded documents, and sets `similarity_top_k` to 3:

```python
query_engine = index.as_query_engine(similarity_top_k=3)
```

The method that produces the engine is `as_query_engine`, called on the index itself.